An accounting firm lets Claude click through an old desktop invoicing program. The first screenshot goes back in the same result format that the firm's custom tools use, and the Claude API rejects it.

Computer use and browser use are toolsets, and a `tool_use` block for one of their member tools carries `toolset_name` (`"computer"` or `"browser"`). The answering `tool_result` must echo that value; leaving it out gets the result rejected.

```json
{
  "type": "tool_result",
  "tool_use_id": "toolu_01",
  "toolset_name": "computer",
  "content": [
    {
      "type": "image",
      "source": {
        "type": "base64",
        "media_type": "image/jpeg",
        "data": "/9j/4AAQSkZJRg..."
      }
    }
  ]
}
```

Member results also accept fewer content types than custom tool results: only `text` and `image` blocks. An invoice can't be attached here as a `document` block. Browser use adds one exception: its results may include a single `browser_state` block, and its tab-management members return that block alone.